Cleanup of the Zoom Video SDK follows a specific order in one of the Windows samples: leave comes first, removeListener second, cleanup third and destroy last. The production quality review in the partner-built Zoom plugin's Video SDK Windows guide approved that order under its "Cleanup sequence" check. The sample that uses it is the native C++ Win32 project named ZoomVideoSDK.Win32.